If media state gets stuck in a Flutter app built on Zoom's Video SDK, the suspects are a listener binding or ordering issue, or else a problem with permissions or a device. This pairing of symptom and cause is the second branch of the fast decision tree in the Video SDK Flutter 5-Minute Preflight Runbook, a checklist in the partner-built Zoom plugin for Claude on GitHub at anthropics/knowledge-work-plugins.